**Customer-owned storage**, part of Enterprise Frontier Safeguards (EFS, in beta), keeps a workspace's Sealed Safety Data in a bucket in your own cloud account, but it starts after a lag. A workspace with no earlier bucket usually begins using your Amazon S3 bucket within 10 minutes, and it can take longer. Meanwhile `slab/` or `safeguards-data/slab/` might show no new objects, and that workspace's Sealed Safety Data might go to Anthropic-managed storage. Both are expected after a successful setup. On Claude Platform, an existing Legacy Zero Data Retention workspace getting its first bucket is an exception to the storage risk.